An accurate description of what a user contributed to a threaded Slack conversation depends on the thread's full context. For that reason, step 4 of the `standup` command, which belongs to the partner-built Slack plugin in the anthropics/knowledge-work-plugins repository and drafts standup updates from recent Slack activity, has Claude retrieve that context for any found message that sits in a thread. The tool it names for this is `slack_read_thread`.